Two engineers at a sports-statistics vendor each report a 404 from the Claude API's beta requests for Anthropic's eligibility list, the file that shows which end customers (client companies) can be eligible for zero data retention (ZDR). Their fixes differ.

A 404 when listing versions (`eligibility_lists.list`) points to access. Check that the Platform Zero Data Retention terms were accepted and that the credential belongs to the organization serving the end customers. Access can take a few minutes. A continuing error or an empty `data` list goes to the Anthropic account team. A platform whose end customers apply to Anthropic directly gets no list, so this 404 is expected there.

A 404 when downloading (`eligibility_lists.download`) calls for finding the newest version again and using its ID.